Claude Meetings, the feature that adds Claude to Google Meet calls to write notes and action items, is not open to every organization during its beta. Anthropic said on November 12, 2026 that while it is in beta, some organizations can't use it, including those with zero data retention (ZDR), a HIPAA-ready configuration, or customer-managed encryption keys (CMEK).